Skills from MCP servers, also called MCP skills, have two minimum Claude Code versions. The feature requires Claude Code v2.1.331 or later in general. When the server is a claude.ai connector, the requirement rises to v2.1.347 or later. Organizations control the feature with the managed `disableDirectMcpSkills` setting for servers other than connectors, and with the **Skills over MCP** switch for connectors.